Picture two installs that share a certificate authority (CA) on one Claude Enterprise MCP tunnel. While cleaning up after correcting the first install's tunnel ID, an Owner removes trust in that CA without comparing fingerprints, and the second install's requests fail from that moment. Recovery takes either an Owner adding the CA back or a replacement of the CA. The cause is a **revoked CA** that an install was still using.